The SDK Key and the API Key are two different credentials for the Zoom Cobrowse SDK. The SDK Key appears in the CDN URL that loads the SDK and in the `app_key` claim of the JSON Web Token (JWT). The API Key serves REST API calls, which are optional. The Zoom plugin's get-started guide shows the SDK Key inside the CDN address:

```javascript
loadJs(`https://us01-zcb.zoom.us/static/resource/sdk/${ZOOM_SDK_KEY}/js/2.13.2`);
```